Unexamined preference tends to hide behind phrases such as "culture fit," "vibe" or "seems like one of us." Salary history carries existing pay gaps forward, and many states make it unlawful to ask. Arrest records and convictions unrelated to the role are heavily regulated, which makes them a matter for the business owner's counsel. On that reasoning, Anthropic's hiring-screener skill, in the small-business plugin, instructs Claude to keep all of these out of a candidate's score, rank and commentary.